`external_key_validation_timed_out` is returned with HTTP status 400 by the Claude API's Create Workspace endpoint, `POST /v1/organizations/workspaces`. It reports that Anthropic's validation of the External Key, the customer-managed encryption key (CMEK) configuration given in `external_key_id`, did not finish in time, so the request was refused. The remedy is to wait a moment and then send the request again.